**Show the Claude for Government Web import banner** is a setting under Config > Appearance that Claude for Government release 2026.09.24.2 added. For organizations linked to Claude for Government Web, Claude Desktop 2.9939.2 or later shows members a banner inviting them to bring over their chats and projects. Release 2026.09.30.1 let the banner come back a few days after a member skips it, until they run the import or have skipped it a few times; this needs Claude Desktop 2.16120.0 or later.